Claude API 529 Overloaded errors can be handled with more than exponential backoff. Three further mitigations are available. An application can switch to a different model, and Haiku is often less loaded. It can spread its requests over time. It can also implement request queuing. These options address an error caused by high API demand or by service capacity being reached.